The Enterprise Admin Console, where Anthropic hosts an organization's Claude Desktop 3P configuration, calls for an early step when devices already have a Claude Desktop configuration. Administrators should prepare to migrate those devices before anyone signs in to the console's organization. Claude Desktop can bring users' earlier work along, but whether it does so by default depends on the inference provider, the service that handles the organization's model requests.